When the version travels in an `anthropic-version` header, `model` sits in the JSON body, and streaming is requested with `"stream": true`, a request follows the Claude API format. Only one of the two Google Cloud offerings of Claude uses that format. It exposes `/v1/{endpoint}` paths, and its URLs include a workspace ID and end like this:

```text
.../invoke/v1/messages
```

That offering is Claude Models on Google Cloud (Anthropic managed).